A 1.1x multiplier on a Claude Platform on AWS bill corresponds to inference that stayed inside US data centers. Without the multiplier, at standard pricing, the request was free to run in any data center that Anthropic operates worldwide. These are the platform's two inference geographies: the restricted, 1.1x one is named US, and the worldwide one with standard pricing is named Global.